**Matching every method or path in a Claude Tag allow entry**

Suppose a Claude Tag Bundle should allow all HTTP methods and all paths on one host. That is possible for methods and paths, but ports stay explicit: an allow entry has to list them, and only a block entry can cover every port without a list.

```json
{
  "match": {
    "hosts": ["example.com"],
    "ports": [443],
    "methods": null,
    "path_patterns": null
  },
  "action": {"type": "allow"}
}
```

The value that means "every" in these `match` fields of the beta Claude Tag API, offered to Claude Enterprise organizations, is `null`.